A logistics company's dispatch tool, written in C#, builds its own HTTP requests to the Claude API and does not use the Anthropic SDK. The developer traces the dispatch workflow and wants the API's trace records tied to the step that sent each request.

For raw HTTP or another client, Claude API spans connect to your OpenTelemetry traces through the request headers. The code injects the trace context of the active span, meaning the information that identifies the current trace and span, into those headers:

```csharp
new TraceContextPropagator().Inject(
    new PropagationContext(Activity.Current?.Context ?? default, Baggage.Current),
    request,
    (carrier, key, value) => carrier.Headers.Add(key, value));
```

`Activity.Current` supplies the active span, `request` is the outgoing request, and the lambda adds each key and value as a header. `TraceContextPropagator` and `PropagationContext` come from `OpenTelemetry.Context.Propagation`, and `Activity` comes from `System.Diagnostics`.